**Refining an Agent Skill with real execution**

The first draft of an Agent Skill usually needs refinement. The method is to run the skill against real tasks and then feed the results back into the creation process. All results go back in, not just the failures. Three questions guide the revision: What triggered false positives? What was missed? What could be cut?